Mount failures and background-sync failures for memory stores are logged by the worker in a Claude Managed Agents (beta) self-hosted environment. They are not reported to the session, so no session event describes them. The worker in question is the SDK `EnvironmentWorker` (Python, TypeScript, Go), which downloads each attached store to `/mnt/memory/<store-name>/` and syncs it on an interval. Troubleshooting either kind of failure begins with that worker's log, where lines such as `cannot create the memory store's folder` identify the cause.